**Which limit controls which surface on Claude Enterprise? A decision guide**

Four surfaces beyond chat, Claude Code and Claude Cowork draw on a Claude Enterprise organization's usage: Claude for M365, Claude Design (beta), Claude in Chrome and Claude Tag (Claude in Slack, beta). Each shows up as its own product in Analytics, the spend export and the Analytics API. They are not all controlled the same way.

**To cap spend in Excel, PowerPoint, Word or Outlook:** use the ordinary limits. The Claude for M365 add-ins fall under the same org, group and per-user spend limits and the same model restrictions as other surfaces.

**To cap Claude Design (beta):** use the ordinary limits here as well. It bills from the organization's consumption at standard API rates, and org, group and per-user limits apply.

**To manage browsing in Chrome:** go to Organization settings > Cowork. The Claude in Chrome side panel runs as a Claude Cowork session, so a multi-step browsing task consumes tokens the way other Cowork agentic work does.

**To cap Claude Tag work in Slack channels:** set the dedicated Claude Tag spend limit at claude.ai/admin-settings/usage/claude-tag, where optional per-channel limits are also available. Channel work is charged to the organization's usage balance and not to any individual seat, which means per-user and group limits do not cap it.

**To account for direct messages with Claude Tag:** look at the sender. A DM bills to the seat of the person who sent it.